**`claude-button` and conflicting site styles**

The `claude-button` class styles the sign-in and Linked billing buttons of Claude Platform OAuth (beta), but a rule in the site's own style sheet can override it. A rule for `.nav a` is one example. Once overridden, the button no longer matches its specified colors and sizes. To keep the design, write the site's rule so that it skips elements with the `claude-button` class. One way to do so in CSS:

```css
.nav a:not(.claude-button) {
  /* the site's navigation link styles */
}
```